**Q: How do I tell the Claude Tag API which organization or workspace to act on? I've been sending `anthropic-workspace-id` and it seems to do nothing.**

It does nothing here. The Claude Tag API (beta, Claude Enterprise only) ignores the `anthropic-workspace-id` header, since nothing in Claude Tag belongs to a Claude Platform workspace. You can drop it.

You don't name an organization either. The Enterprise Admin API key decides that: each request acts on the organization the key belongs to, and no request specifies one. For this to work, the key has to belong to your Claude Enterprise organization as a whole.